**Making sure Claude answers a channel message**

Someone who needs a certain answer in a channel should include `@Claude` in the message, because the mention is what guarantees that Claude Tag replies. Leaving the mention out does not rule out a response. Untagged messages in channels and group DMs still get one when Claude decides they call for it. In a one-to-one DM, or in a thread that Claude has already joined and that has not been quieted, Claude Tag responds with no mention at all.